**Q: I added an allow rule that matches `rm`, yet Claude Code still asked for approval when the command would have deleted my working directory. Is my rule broken?**

Your rule isn't the problem, because this is a built-in safeguard. When Claude Code's permission mode is set to `default`, an `rm` or `rmdir` command recognized as removing your working directory or another critical path needs approval. A matching allow rule doesn't skip that approval.

There is an exception to know about. Under the sandbox's auto-allow mode, some critical-path removals in inline scripts run without that approval. Also keep in mind that this check is a permission gate, not a sandbox. If your goal is to control what the agent can write, use filesystem controls.